A junior associate at an investment firm is asked whether a small battery maker deserves a closer look. He tries to write a checklist first and gets stuck: he cannot tell whether financials or regulatory filings matter more until he understands the business model.

This kind of task suits an agent built with the Claude Agent SDK, for two reasons. First, the question does not contain its own answer, so something has to query external systems such as search engines, databases and APIs. Second, the workflow cannot be fixed in advance, because each discovery determines the next search.

The simplest version, in Python, calls the SDK's `query()` function with his question and `allowed_tools=["WebSearch"]`, which lets the agent search the web without asking for approval and then synthesize its findings. Competitive analysis, technical troubleshooting and literature reviews follow the same pattern as investment research.